**Why an account may not yet show full-tool connectors**

An account that has not received the new Claude, the version that brings chat and Cowork together, will not show connected tools opening in full. The plan is not the limiting factor: Anthropic's changelog said the rollout covered all plans, in the Claude desktop app and on the web. The feature tied to this rollout is the update allowing interactive connectors to open a whole tool in Claude.